# Troubleshooting: a session is missing, grey or frozen in agent view

These entries apply to Claude Code's agent view, the research preview screen that `claude agents` opens to list background sessions.

**A session open in another terminal has no row.**
Interactive sessions stay out of the list until you background them. Run `/bg` in that session, or press `←` on an empty prompt. In a fresh session with no messages, `/bg` asks you to send one first.

**Subagents or teammates have no rows.**
This is expected. When a session spawns subagents or teammates, agent view does not list them separately.

**A background session from another repository is absent.**
Check how you launched the view. Plain `claude agents` shows all your background sessions across projects, no matter which directory you ran it in. A filter hides sessions started elsewhere:

```bash
claude agents --cwd ~/projects/my-app
```

That command keeps only sessions started under `~/projects/my-app`. A move into a worktree is not the cause of a missing row, since a session that relocated under `~/projects/my-app/.claude/worktrees/` remains listed. Drop `--cwd` to see everything again.

**A row has turned grey.**
Grey is the Stopped state, and it has three causes: you stopped the session with `Ctrl+X` or `claude stop`, something outside Claude Code ended its process, or it ended while the background service was off. Stopped differs from Failed, which is red and means the task ended with an error.

**A session no longer responds after the machine woke.**
If Claude was partway through a response when the machine went to sleep, the session can come back unresponsive. Open it. The supervisor, the separate process that runs background sessions, restarts the session's process, and the interrupted response picks up at the point where it stopped.